**`vault_id` path parameter of Delete a Vault**

`vault_id` is the only path parameter of Delete a Vault (`DELETE /v1/vaults/{vault_id}`), a beta endpoint of the Claude API. It is a string holding the unique identifier of the vault to delete. Vault IDs start with the prefix `vlt_`, as in `vlt_011CZkZDLs7fYzm1hXNPeRjv`. With that ID filled in, the request line reads:

```
DELETE /v1/vaults/vlt_011CZkZDLs7fYzm1hXNPeRjv
```